Procurement at a national grocery retailer hands its developer a list of conditions before a shelf-planning tool built on the Claude API can roll out to every store: request limits sized to the chain, better pricing at its volume, an assigned support channel, and contract wording of its own.

That list matches what enterprise pricing covers. For enterprise customers with specific needs, Anthropic can discuss:

- Custom rate limits (the caps on how many requests can be made)
- Volume discounts, which are negotiated case by case
- Dedicated support
- Custom terms

There are two ways to start. The developer can email sales@anthropic.com, or contact sales from the Claude Console at https://platform.claude.com/spending/rate-limits. Sending procurement's four conditions in that first message gives the discussion a concrete agenda.